**One turn, two clients: tracing the same session through both TypeScript tool loops**

Anthropic provides two TypeScript patterns for answering custom tool calls (calls that your client executes) in Claude Managed Agents, both on `client.beta.sessions`: a simple streaming loop and the reference custom tool loop. The table follows one eventful turn through each.

| Moment | Simple streaming loop | Reference loop |
|---|---|---|
| Start | Open the stream, then send the `user.message` | Send the `user.message`, then start the loop |
| The agent issues two calls | Awaits each call inside the event handler | Answers both side by side |
| A tool throws | Stops | Reports the failure as the tool's result |
| Sending a result fails | Stops | Retries the send, unless a retry can't change the answer |
| The stream drops | Not handled | Reconnects |
| An interrupt closes a call while someone is approving it | The tool still runs | Handled |
| The process restarts | Not handled | Picks up from the session's events |

The first row matters because the reference loop reads the session history as its opening move. If the latest turn in that history is over, the loop ends at once, so the new message has to be sent beforehand.

The reconnect and restart rows share one cause. The reference loop keeps each call's state from the events that the session itself holds, and those are still available to a new connection or a new process. One cost remains: a tool that was in progress when the process died runs again, so tools must be safe to repeat.

For sends, the reference loop configures the client like this and adds its own retry, 10 seconds apart, on top:

```typescript
const sessions = client.withOptions({ maxRetries: 10 }).beta.sessions;
```